Partial results of a multi-step task have to be held somewhere, and the location tells the three Claude Agent SDK approaches apart. Results that build up in Claude's own context window indicate a single agent. Results that collect in a lead agent's context window come from subagents, the workers it delegates to. When they sit in the variables of an orchestration script, the run is a dynamic workflow, which Python programs can launch with `claude-agent-sdk` 0.2.90 or newer.